**Should my gateway build a custom message history for each Claude model it routes to, so that older models don't hit `model_binding_mismatch`?**

No. `model_binding_mismatch` means that the receiving model cannot read `thinking` blocks produced by another model, and reshaping the history does not cure that. Send identical `messages` to every model. The one exception is a model that rejects `role: "system"` messages: leave those out for that model.

What remains is a routing decision with two options. You can pin the conversation to the model that produced the thinking, which keeps the reasoning in use. Or you can keep routing and accept that the older model's turns run without the newer reasoning. In the second case, report the loss as reasoning lost by routing, not as a history edit.